A finance reporter on deadline needs current figures from a crypto exchange: what prices are doing now, what orders are waiting and what has recently traded. He would rather not wire up a separate feed for each kind of figure.

Gemini MCP, the plugin that brings the Gemini digital-asset exchange into Claude, covers these needs through a single connection. According to its marketplace listing on claude.com, that connection gives Claude real-time access to Gemini's public market data: live prices, tickers, order books, candles and trade history, across both spot and derivatives. An order book is the list of waiting buy and sell orders, and candles summarize price movement over intervals of time. Because all five kinds of data arrive over one connection, the reporter adds the plugin to Claude and asks his questions in natural language. The answers are drawn from Gemini's APIs.